`ANTHROPIC_GOOGLE_CLOUD_WORKSPACE_ID` selects the workspace for `ant` CLI calls to Claude Models on Google Cloud (Anthropic managed), and the `--google-cloud-workspace-id` flag does the same. Leave the similarly named `ANTHROPIC_WORKSPACE_ID` and `--workspace-id` unset. The CLI still sends their value as an `anthropic-workspace-id` header, which this offering's requests must not carry.

```bash
unset ANTHROPIC_WORKSPACE_ID
export ANTHROPIC_GOOGLE_CLOUD_WORKSPACE_ID=<your workspace ID>
```